**From a permissions spreadsheet to enforced rules**

At a board game publisher, a spreadsheet records which internal tools may call Claude: the rules assistant may generate answers, and the cost estimator may only count tokens. Nothing enforces the sheet.

Claude Platform on AWS leaves access control to AWS IAM, so these rules can become policies. Standard IAM syntax grants or denies particular API actions on particular workspaces for a principal, meaning the identity that makes the call. The estimator's statement could read:

```json
{
  "Effect": "Allow",
  "Action": ["aws-external-anthropic:CountTokens"],
  "Resource": "arn:aws:aws-external-anthropic:*:*:workspace/*"
}
```

That resource ARN uses wildcards to match workspaces. The rules assistant gets `aws-external-anthropic:CreateInference` on the same resource. Both tools also need the AWS STS actions `sts:GetWebIdentityToken` and `sts:TagGetWebIdentityToken` before any request succeeds.